A solar-panel installer's quoting tool runs two agents: one with built-in tools and one that queries the company's parts server. The developer shuttles text between them because she assumed they couldn't be merged.

They can. Claude Managed Agents lets one `tools` array hold the built-in toolset, `agent_toolset_20260401`, next to an MCP toolset. In TypeScript (beta):

```typescript
const agent = await client.beta.agents.create({
  name: "MCP Agent",
  model: "claude-opus-5-6",
  mcp_servers: [
    { type: "url", name: "my-tools", url: "https://my-mcp-server.example.com/sse" },
  ],
  tools: [
    {
      type: "agent_toolset_20260401",
      default_config: { enabled: true, permission_policy: { type: "auto" } },
      configs: [
        { name: "web_fetch", enabled: false },
        { name: "web_search", enabled: false },
      ],
    },
    { type: "mcp_toolset", mcp_server_name: "my-tools" },
  ],
});
```

Both web tools stay off unless the job needs the web. Under the `auto` permission policy a call can pause for approval. When nobody is watching the run, answer `deny`, and never answer `allow` to every paused call.